**`disableAutoMode` for local Claude Code project threads**

The `disableAutoMode` setting, with the value `"disable"`, lets a Claude Code project thread on your computer run in a mode other than auto mode. Put it in a settings file and pass that file with `--settings` when you start Remote Control, the feature that runs project threads locally:

```bash
claude remote-control --settings <file>
```

After that, `permissions.defaultMode` can pick another mode, such as `default`, `plan`, or `dontAsk`. That key can live in the same file or in that computer's settings. Projects are in public beta.